**Q: Just checking: if Claude Tag saves a note in one public Slack channel, it won't bring that note up in a different public channel anymore?**

Correct. The Claude Code 2.1.268 changelog lists a change to how Claude Tag handles memory in public Slack channels. Each channel now keeps its own notes, and Claude no longer recalls notes that it saved in other public channels. Workspace notes are treated differently: they stay shared. A note saved for one public channel therefore remains with that channel, while workspace notes continue to be shared as before.